# Worked Example: What Anthropic Does With One Thumbs-Down in Claude for Work

Priya uses Claude for Work, one of Anthropic's commercial products, to draft a project update. She has the Google Drive connector in use, and she also copies two paragraphs from a Drive document directly into the chat. She dislikes the draft and submits feedback with the thumbs down button.

**What is stored, and for how long?** Anthropic saves the entire related conversation in its secured back-end. The record includes the conversation's content, any custom style Priya applied, her conversation preferences and the model settings. Retention lasts up to 5 years.

**Does the Google Drive material go along?** Raw content from connectors such as Google Drive is not part of feedback data, and the same exclusion covers remote and local MCP servers. The two paragraphs that Priya copied in are a different case, because data copied directly into the conversation with Claude may be included.

**Is the report tied to her?** Before Anthropic uses the feedback, it de-links the feedback from her user ID and from the customer ID. Anthropic also does not combine the feedback with Priya's other conversations with Claude.

**What can it be used for?** As permitted under applicable laws, Anthropic may use the feedback to:

- analyze how effective its services are
- conduct research
- study user behavior
- train its AI models

A thumbs up would have followed the same rules, since they apply to feedback given through the thumbs up / down button in either direction.